**Q: We already track all our matters in a docketing system. How does `docket-watcher` learn which cases to monitor, and how would our system fit in?**

The `docket-watcher` agent, a managed-agent template in Anthropic's anthropics/claude-for-legal repository, takes its portfolio from the deploying team's litigation-legal configuration. It reads `matters/_log.yaml`, plus the `docket_id` and `court` values for each matter.

If your docketing system is the source of truth for your matters, the README offers two ways to connect it. You can front the system with an MCP, or you can set up a scheduled sync into the config path. Loading the portfolio is one of the adaptation steps that the README says must be done before the template will work in production.